`IZoomVideoSDKVideoSource` lets an application inject its own video into a Zoom Video SDK for Linux session. The Zoom plugin's Linux guide in anthropics/knowledge-work-plugins overrides four methods, keeps the sender passed to `onInitialize`, and registers an instance on the session context before joining.

```cpp
class MyVideoSource : public IZoomVideoSDKVideoSource {
public:
    virtual void onInitialize(IZoomVideoSDKVideoSender* sender,
                             IVideoSDKVector<VideoSourceCapability>* caps,
                             VideoSourceCapability& suggest) override {
        video_sender_ = sender;
    }
    virtual void onStartSend() override {
        // Start sending video frames
    }
    virtual void onStopSend() override {}
    virtual void onPropertyChange(...) override {}

    void SendFrame(char* y, char* u, char* v, int w, int h, int rotation) {
        if (video_sender_) {
            video_sender_->sendVideoFrame(y, u, v, w, h, 0, rotation);
        }
    }
private:
    IZoomVideoSDKVideoSender* video_sender_ = nullptr;
};

// Set before joining
session_context.externalVideoSource = new MyVideoSource();
```